**Q: My understanding is that the bio-research plugin's risk assessment skill counts it as healthy when the riskiest tests run within the first six months. Correct?**

Correct. "Highest-risk tests happen in first 6 months" is the first of five good shape indicators in Anthropic's skill. The other four are that multiple paths to success exist, that there are clear plans for what to do if key assumptions fail, that risk is distributed across the timeline, and that the work is "Testing assumptions, not confirming hopes." Early testing is therefore one sign among several, and the skill also looks for fallback plans and for more than one way the project can succeed.